**`previous_message_id` can't point at a fallback model's response**

`previous_message_id` is the field that a continue request uses to extend a Claude API message thread (beta, header `message-threads-2026-08-12`), a conversation held on the server so that later requests carry only new messages:

```json
"thread": {"type": "continue", "previous_message_id": "<previous id>"}
```

The `id` of a response from a fallback model doesn't work in this field. A thread keeps one model, so when server-side fallback lets another model answer, the API returns that response normally but doesn't store the turn.